The `compaction` param, which makes a request return a summary block under the `compact-2026-09-04` beta, can't be set on an Anthropic Python SDK tool runner. The runner sends requests in a loop, and each one would compact the conversation again. Call `runner.compact_before_next_turn()` on the runner from `client.beta.messages.tool_runner()` to schedule a compaction instead. That method has one conflict to watch for: it raises if `context_management` has a `compact_*` edit.